**Q: Before I estimate this ticket: what's on the checklist for pointing our existing Claude API integration at Claude Platform on AWS?**

The checklist has three items, because Claude Platform on AWS (Anthropic's platform reached through an AWS account) exposes the same API endpoints as the first-party Claude API.

1. **Base URL.** Requests go to the host `aws-external-anthropic.{region}.api.aws`.
2. **Authentication.** AWS provides this layer, through SigV4 signing or an API key.
3. **Workspace header.** Add `anthropic-workspace-id`, which says which workspace the request targets. Inference and resource requests need it, and Admin API requests don't.

Endpoint paths stay off the list. If you adopt the SDK's platform client (`AnthropicAWS` in Python, currently in beta), it takes care of SigV4 signing, region-based base URL construction and the workspace header.